**When `sshTransport` is overridden in Claude Desktop on Windows**

`sshTransport` is a Claude Desktop setting with values such as `builtin` and `system-openssh`. The app uses its built-in SSH client whatever this setting says when a Windows device has no `sshClientPath`, no usable OpenSSH client, and no `ssh-keygen.exe` on the user's `PATH`. In that situation, Claude Desktop 6.6395.0 or later runs the `ssh-keygen.exe` that Git for Windows installs in `Program Files\Git\usr\bin`, if one is there.